A language tutor teaches beginner and advanced classes and wants her email contacts sorted by level. When a student moves up, she needs to take him out of one set and put him in the other.

Seven group tools in the MailerLite plugin for Claude address this sorting. Four concern the groups themselves:

- `list_groups`
- `create_group`
- `update_group`
- `delete_group`

The other three concern who belongs to a group:

- `get_group_subscribers`
- `assign_subscriber_to_group`
- `unassign_subscriber_from_group`

For the tutor, setting up the two levels matches `create_group`. Promoting a student matches `unassign_subscriber_from_group` for the beginner group and `assign_subscriber_to_group` for the advanced one, and checking a class roster matches `get_group_subscribers`. MailerLite's listing in the Claude marketplace says that users work with natural language prompts after connecting Claude with MailerLite, so she can state the change in a plain sentence.